**The $500 limit that was really five dollars**

Diego, a startup's operations lead, meant to give developers $500 a month. He sent `"amount": "500"`, and people were locked out before lunch.

In a Claude apps gateway spend limit, `amount` is a whole-number string of USD cents, so `"500"` is $5 and $500 is written `"50000"`. Diego's corrected `POST` body to `/v1/organizations/spend_limits` is:

```json
{"scope": {"type": "organization"}, "amount": "50000", "period": "monthly"}
```

Two special values behave in opposite ways and are easy to confuse. Setting `amount` to `null` means unlimited. Setting it to `"0"` creates a zero cap, which blocks every request. An admin who types `"0"` intending "no limit" shuts those developers off entirely, so Diego should use `null` whenever he wants no ceiling.